`client.beta.organization.users.list({ limit: 10 })` is the TypeScript SDK call that lists the members of an Anthropic organization. It belongs to the Claude Admin API, which manages the organization and does not send messages. The options are passed as an object. Looping over the result with `for await` auto-pages, meaning that the SDK requests later pages as the loop needs them.

```typescript
for await (const user of client.beta.organization.users.list({ limit: 10 })) {
  // ...
}
```